A contracts paralegal is forwarded an agreement with no cover note, and she cannot tell whether the other company buys from her employer or sells to it. She wonders whether that matters for a first-pass review. For the dpa-review skill in the privacy-legal plugin of anthropics/claude-for-legal, it is the first question to settle. The skill tells Claude to establish the direction of the Data Processing Agreement (DPA) before anything else. If her organization is the processor, with a customer sending its DPA, Claude reads the playbook's "When we are the processor" table. If it is the controller, sending a DPA to a vendor or reviewing the vendor's, Claude reads "When we are the controller". When the direction is unclear, the skill says to ask, because getting it wrong inverts every recommendation.